Tomás teaches an evening coding course, and his students install their packages with yarn. He is writing a handout on getting TypeScript code intelligence in Claude Code, and the first instruction he came across uses npm. He would like a command that matches the tool his class already knows.

A yarn command exists for this. The typescript-lsp plugin, which gives Claude Code features such as go-to-definition, find references and error checking for TypeScript and JavaScript, documents yarn as an alternative way to install the TypeScript language server globally:

```bash
yarn global add typescript-language-server typescript
```

It covers the same two packages, `typescript-language-server` and `typescript`, as the npm version, `npm install -g typescript-language-server typescript`. The plugin's README in Anthropic's `claude-plugins-official` repository offers the two commands as alternatives, so Tomás can print the yarn line on his handout.